**`content_size_bytes` and `content_sha256`**

`content_size_bytes` and `content_sha256` are fields of a memory, a text document in a memory store, as returned by the beta Claude API endpoint List Memories. Both are always set, including when `view=basic` leaves `content` as `null`. They let a client detect that a memory has changed without fetching its content.

```json
{
  "content_sha256": "ba7936d94c84d948a2232088f78228f175df6a8353b2d5bc9228eee5794a0024",
  "content_size_bytes": 28,
  "content": null
}
```